**I'm new to this and honestly lost among all the Ultralytics model names. Can the Claude plugin help me figure out which one to use?**

The Ultralytics YOLO plugin for Claude has a skill for that decision, called yolo-models. It is meant for choosing or comparing Ultralytics models in Ultralytics Platform or in code.

Part of the choice is the model family. The listing names YOLO26, YOLO11, YOLOv8, YOLO-World, YOLOE, SAM, SAM2, FastSAM, RT-DETR and YOLO-NAS. Another part is the model size, which is written as a single letter: n, s, m, l or x. A question such as whether to use YOLO26 or YOLO11, and at which of those sizes, belongs to this skill.